# Handover note for the new owner of our web-and-desktop agent

You're inheriting a service that gives Claude two ways to act, both declared in the `tools` array of one Messages API request. The browser use tool is the `browser_toolset_20260801` entry, and it works inside webpages in a browser we run. Next to it is the computer use tool, in a version our model accepts, for work on the whole desktop. Custom tools and other Anthropic-provided tools can join the same array. Browser use isn't currently available in Claude Managed Agents.

Three things are worth learning before you edit the handlers.

**Names can repeat.** Seeing `screenshot` in a log doesn't tell you which tool was called, because a computer toolset member or a custom tool may share a browser member's name. Read `toolset_name`; browser calls carry `"toolset_name": "browser"`.

**The same numbers mean different places.** A position in a browser call is counted in viewport pixels. A position in a computer call is counted in pixels of the desktop screenshot. Declaring the tools together doesn't link them, so never hand one tool's coordinates to the other's handler.

**Tabs have their own members.** Browser tabs are managed through four calls:

- `new_tab` opens a tab and makes it the active one.
- `list_tabs` reports which tabs exist.
- `switch_tab` makes the tab given in `tab_id` active, and that input is required.
- `close_tab` closes the tab given in `tab_id`.

When you change the tab handlers, check that the active tab is updated after `new_tab` as well as after `switch_tab`, since both calls change it.